**Q: Is it logged when a developer starts a Claude Code session to fix a vulnerability that Claude Code Security found?**

It is. The Compliance API endpoint `GET /v1/compliance/activities` returns a `claude_code_security_vulnerability_fix_session_created` activity when a Claude Code remediation session is created for a vulnerability finding. The event's `session_id` is the ID of the new remediation session, and `scan_id` is the tagged ID of the scan that the finding belongs to.

An optional `access_via` field says how the actor was authorized, for instance as the scan project's `"owner"` or as an added `"member"`. It is absent in two cases: when no project relationship was involved, and when the event was recorded before the field was introduced.